**I use Jujutsu, and a teammate uses Sapling. I remember Claude Code's search picking up files from our version control metadata folders. Is that still how it works?**

That changed in Claude Code 2.1.86, released March 27, 2026. The release added `.jj` and `.sl` to Claude Code's VCS directory exclusion lists, the lists of version control system directories that it skips. `.jj` holds Jujutsu metadata and `.sl` holds Sapling metadata.

The change covered two features: the Grep tool and file autocomplete. After 2.1.86, neither one descended into those two directories. If Jujutsu or Sapling metadata still shows up in Grep results or autocomplete suggestions, run `claude --version` and check whether your install is older than 2.1.86.